**"The right suggestion at the right time in the right place"**

Debugging a program and deciphering API documentation are two developer tasks that Anthropic's customer case study lists for one Claude-powered coding assistant. The company's VP of Ecosystem, Brandon Jung, summed up the tool as "delivering the right suggestion at the right time in the right place," and added that it can help a developer write code, explain it and test it. He was speaking about Tabnine.